After a useful test run, a developer on a homework-help app is tempted to paste his replay script's settings into the shared request builder. The script replays captured conversations to see how much reasoning is lost when the app injects and later strips per-turn reminders. His model doesn't enforce the check by default, unlike Claude Fable 5.2.

The setting is the preserved-thinking field on the Claude API that takes `drop_block` (discard `thinking` blocks whose history changed) or `error` (fail the request). It opts in one request at a time, which lets replayed requests be enforced while production stays untouched.

That same property makes the paste hazardous. Every production request carrying the field becomes enforced, and every conversation that breaks today starts losing reasoning, or failing, at once. Keep the field in the test or eval runner's configuration until the fixes for history edits have landed.